The offset self-check is part of the `onboarding` skill in Claude for Manufacturing. It cross-correlates a single event recorded in two systems and reports the measured difference, which becomes the observed clock skew. Among the timing facts that `onboarding` establishes, the `root-cause-capa` time-alignment reference calls this the useful one: "A declared configuration is what somebody believes; the self-check result is what the clocks actually did."